Covered, Gap and Conflict, marked green, yellow and red, are the three verdicts that a proposed practice can receive when it is held up against a company's current privacy policy. One verdict is given for each of six checks, covering data categories, purposes, third parties / subprocessors, retention, user rights, and disclosure / notice. This table is the policy diff step of direct query mode in the policy-monitor skill, which belongs to the privacy-legal plugin in anthropics/claude-for-legal.